**Q: How do I get `claude-mythos-5-2`? Just change the model string?**

Changing the string isn't enough unless your organization has been verified. Claude Mythos 5.2 is limited to organizations verified through Anthropic's verification programs, and the Cyber Verification Program is one example. You have two ways to request access: apply to the verification program that covers your use case, or get in touch with your Anthropic account team.

In terms of capabilities, Claude Mythos 5.2 matches Claude Fable 5.2 (`claude-fable-5-2`). If you aren't verified, note that Claude Fable 5.2 needs no access approval on the Claude API, so you can build on it without applying to a program.